A goal, an audience, and a timeline come first when planning with Anthropic's Marketing plugin. If a user leaves them out, Claude is instructed to ask for them before going further. The goal might be more signups, greater awareness, a product launch, new leads, or winning back churned users, and the timeline includes fixed dates such as a launch date, event date, or seasonal deadline. The product, differentiators, past campaign performance, brand guidelines, and geographic focus are optional extras. These input rules come from the plugin's campaign-plan skill.